A freelance developer named Mei is asked by a bakery client whether an ordering app could be produced from a plain description. Before answering, she wants to know who does which job: what the AI model produces, where that work is kept, and what turns it into code.

For the Exotool plugin in the Claude plugin marketplace, the listing divides the labor between two parties. Claude handles design, which covers three things: the screens, the logic and the stored data. It does this design work in the user's Exotool account. Exotool handles compilation, turning those designs into the device-side code and the server-side code.

Mei can therefore tell the bakery that she would describe the ordering app, Claude would design it in her Exotool account, and Exotool would compile both sides of a full-stack Progressive Web App (PWA).